**`InitSDK` and `CleanUPSDK` in the Zoom plugin's Linux bot example**

`InitSDK` starts the Zoom Meeting SDK in the Linux bot example of the partner-built Zoom plugin for Claude. It receives an `InitParam` structure holding the web domain, the language and a default-logging flag, and the program exits when the result is anything other than `SDKERR_SUCCESS`. Its counterpart at shutdown is `CleanUPSDK()`, which runs after `bot.cleanup()`.

```cpp
InitParam initParam;
initParam.strWebDomain = "https://zoom.us";
initParam.emLanguageID = LANGUAGE_English;
initParam.enableLogByDefault = true;

SDKError err = InitSDK(initParam);
if (err != SDKERR_SUCCESS) {
    cerr << "InitSDK failed: " << err << endl;
    return 1;
}

// ...

bot.cleanup();
CleanUPSDK();
```